A cinema operator runs its showtime service in a northern cluster and a southern cluster, and a third is planned. The developer giving Claude access would like one signing authority behind all of them, with a single expiry date to watch, and tried to find a way to get that from a setup token.

MCP tunnels in Claude Enterprise don't allow it. A setup token, under which the tunnel stack's setup component creates and adds the certificate authority (CA), can't give several clusters one shared CA. Sharing calls for your own certificates: you create the CA, and an Owner (Owner or Primary Owner) adds it in claude.ai.

From there the operator chooses between "your own CA", where the setup component issues and renews the server certificate, and "your own server certificate", where the team does. Deploying with `kubectl apply` or Kustomize requires the latter.